# Command or portal: choosing how to register the local Microsoft 365 connector's Entra app

The local Microsoft 365 connector in Claude Desktop on 3P signs users in through a Microsoft Entra app dedicated to local mode. An administrator can create that app in two ways.

**The generated command fits when** you work in the Enterprise Admin Console, or in the in-app configuration window of Claude Desktop 20.24353.0 or later, and a Microsoft Entra administrator can run it in Azure Cloud Shell (Bash). Fill in **Tenant ID**, **Access**, and **Azure cloud** on the connector's entry first, then look under **Client ID** for **Create the Microsoft Entra app with a command**. One run creates the registration, approves its permissions organization-wide, and prints both IDs.

**The portal fits when** the command isn't available to you or you want to set each option yourself. Start at **Entra admin center → App registrations → New registration**, give the app a name such as `Claude Desktop M365 Local`, and choose *Accounts in this organizational directory only* as the supported account type. After the redirect URIs and **Allow public client flows** are set, add the delegated Microsoft Graph scopes that the connector will request and select **Grant admin consent** for your organization. The defaults are:

| Area | Scopes |
| - | - |
| Mail | `Mail.Read`, `Mail.Read.Shared` |
| Calendars | `Calendars.Read`, `Calendars.Read.Shared` |
| Files and sites | `Files.Read.All`, `Sites.Read.All` |
| Chat and meetings | `Chat.Read`, `OnlineMeetings.Read` |
| Other | `User.Read`, `offline_access` |

The app's overview page shows the Application (client) ID and Directory (tenant) ID that Claude Desktop needs.

**Both routes leave one task open.** The Conditional Access policy against device-code phishing is applied separately, even after the command succeeds. It blocks the device-code authentication flow and is scoped to All resources.